Daniel turned off the one-line tips under the Claude Code spinner in his personal settings, yet they reappear in his team's repository. He considered editing the team's committed file, which would change things for everyone.

Settings precedence explains it: when a key appears in several places, Claude Code takes the value from the highest level that sets it. From highest to lowest:

1. Managed settings, deployed by the organization
2. Command line, `--settings <file-or-json>`, for one session only
3. Project local, `.claude/settings.local.json`
4. Shared project, `.claude/settings.json`
5. User, `~/.claude/settings.json`

The team's shared file outranks his user file. Project local outranks both, so Daniel adds this to `.claude/settings.local.json`:

```json
{
  "spinnerTipsEnabled": false
}
```

List keys such as `permissions.allow` are combined across files instead of overridden.